**No Console access, and a workspace ID to fill in**

A new team member is configuring a client for Claude Models on Google Cloud (Anthropic managed), the Anthropic-operated Claude API billed through Google Cloud Marketplace, but has no Claude Console login. The workspace ID must then come from a colleague who can sign in to the Console and open Settings > Workspaces. When the value arrives, its first characters show whether it is the right kind of identifier: a workspace ID starts with `wrkspc_`.